**Q: A colleague told me that the pitch-deck skill in Anthropic's Pitch Agent plugin ranks consistent rounding above extra precision. Did she get that right?**

She did. The skill's calculation reference, `calculation-standards.md` in the anthropics/financial-services repository, states that "Consistency matters more than precision" and calls for the same rounding across similar figures. That is one of four rounding principles in the file. Another is that rounding should not materially change a figure, so smaller values need finer precision. A third applies when creating ranges: the low end is rounded down and the high end is rounded up. The last covers summary statistics such as the mean and median, which should match the precision of the input data.